**Worked example: extending a deck with Claude for PowerPoint**

Consider an analyst who has a Claude account on the Team plan and uses a supported version of PowerPoint on Windows. She has two jobs: add slides to last quarter's presentation, and produce a new deck from her department's template. Anthropic's changelog describes the behaviors of Claude for PowerPoint that bear on each job.

**Job one: adding to an existing deck.** The presentation already has a look and a set of conventions of its own. Claude for PowerPoint follows the look and conventions of whatever deck or template a user adds to, so her existing file is the guide for the new slides.

**Job two: a new deck.** Here the department template is the base, since Claude starts from the user's templates. Claude for PowerPoint now builds slides in parallel, meaning several at once, and Anthropic says this returns a full deck sooner.

**The data slide.** One slide in the new deck has to present her sales figures. Claude picks a chart that fits the data she supplies.

**The account behind the work.** Both jobs run on the Claude account she already holds. Claude for PowerPoint uses that existing account, and the usage limits of that account are the ones that govern her work in PowerPoint.